**Three containers, one broken tunnel pod. What goes after `-c`?**

*Helm rollout of a Claude Enterprise MCP tunnel is stuck, and I'm unsure whose log explains it.*

The new pod's status decides. For `Init:Error` or `Init:CrashLoopBackOff`, read the `check` container:

```bash
kubectl -n mcp-tunnel logs <pod> -c check
```

For `CrashLoopBackOff`, read the other two, each with `--previous`:

```bash
kubectl -n mcp-tunnel logs <pod> -c tunnel-client --previous
kubectl -n mcp-tunnel logs <pod> -c mcp-proxy --previous
```

The error names a value, so correct that value and apply the change. A certificate error in the `check` log is handled differently: go through the causes of `tls handshake failed`. Act promptly, since the old pods serve only until they restart.